**Q: When the `user_profile.program_status_updated` webhook fires, can I update our database from the event alone? Also, my follow-up lookup sometimes gives a 404.**

Use the event as a signal to fetch current data. This organization webhook event on Claude Platform tells you that a customer's Enterprise Frontier Safeguards (EFS) status might have changed. Take the ID in `data.user_profile_id`, retrieve that user profile, and base your action on its `programs.efs` field (`Programs.Efs` in C# and Go). What you read there can be more recent than the event that prompted you, and the retrieved status is the one to act on.

The 404 has a specific meaning: when retrieving the named user profile returns it, that profile has been deleted.